To show clients how a covered company's quarter fits its recent trend, an earnings update carries 8-12 charts. Three track quarterly progress in revenue, earnings per share (EPS) and margins. Others present revenue by segment or geography, key operating metrics, a summary of beats and misses against estimates, revisions to estimates, and valuation. Producing them, with attention to quarterly trends and what's new, takes 1-2 hours in Chart Generation, the third phase of the earnings-analysis skill in anthropics/financial-services.